**If-then rules for deploying Claude in the new Microsoft Foundry portal**

In Microsoft Foundry, a resource is the container and a deployment is a Claude model instance within it. These rules cover the conditional parts of creating both.

**If you have no resource yet,** create one, or create a Foundry project and use the resource that it creates for you. In both cases the Azure region must be one where your chosen Claude model is available.

**If the model is Claude Opus 5.6** (`claude-opus-5-6`), check its data retention requirement before you deploy. It comes in one hosting option only, Hosted on Anthropic.

**If you need Azure hosting or a US Data Zone deployment,** set Claude Opus 5.6 aside and choose a model hosted on Azure.

**If this is your first Claude deployment,** expect the Azure Marketplace terms. Review them, pick an industry, and select **Agree and Proceed**. Doing so accepts the terms and subscribes you to the Marketplace offer.

The remaining rules apply to the three settings in the pane that **Deploy** > **Custom settings** opens.

**If you want a name other than the model ID,** enter it in **Deployment name** now. The field defaults to the model ID, and the name cannot be changed after the deployment is created.

**If the hosting option matters to you,** look at **Model version**, which is the setting that determines it.

**If the deployment is hosted on Azure,** **Region scope** can be **Global** or **Data Zone**. Selecting **Data Zone** produces a US Data Zone Standard deployment, whose inference stays within the United States.

**If the deployment is hosted on Anthropic,** select **Global** for **Region scope**.